Little changes in SDK request code, and more in cURL, when you go from Google managed to Anthropic managed Claude Models on Google Cloud. With cURL, update three things: URL, headers, and body. With an SDK, replace the client, confirm that every feature you use is supported on the Anthropic managed offering, and fix IDs of models earlier than Claude 4.6 by putting a hyphen where `@` preceded the snapshot date, so `claude-haiku-4-5@20251001` turns into `claude-haiku-4-5-20251001`. Beyond those edits, your Messages API calls stay the same.